# Runbook: adding a new CA to Agent Proxy runners

This runbook is for Claude Code self-hosted runners built from a Dockerfile that use the self-hosted Agent Proxy (public beta). Runners and sessions, including git and requests to `api.anthropic.com`, depend on two certificate authorities (CAs): interception and serving. A new serving CA changes that set. So does a TLS terminator placed in front of the proxy, because the CA behind the terminator's certificate then replaces the serving CA.

**Stage the files.** Place the new certificate next to the Dockerfile under its own name. For a VM proxy, the CA script writes to `/etc/agent-proxy`, and only CA `.crt` files should be copied from there.

**Extend the `COPY` line**, which stays above `ENTRYPOINT` and any `USER` line:

```dockerfile
COPY interception-ca.crt serving-ca.crt serving-ca-new.crt /usr/local/share/ca-certificates/agent-proxy/
```

The `RUN` step after it calls `update-ca-certificates` and joins every `.crt` file into `/etc/ssl/agent-proxy-cas.pem`. `NODE_EXTRA_CA_CERTS` points to that file, while `SSL_CERT_FILE` and `REQUESTS_CA_BUNDLE` point to `/etc/ssl/certs/ca-certificates.crt`.

**Build.** Anthropic's `RUN` step includes two checks that fail the build:

```dockerfile
 && ! grep -q 'PRIVATE KEY' ./*.crt \
 && (for f in ./*.crt; do [ "$(grep -o -- '---BEGIN' "$f" | wc -l)" = 1 ] || exit 1; done) \
```

The first rejects a private key, and the second rejects a file with several certificates. Split a chain into separate `.crt` files, each listed on `COPY`.

**Verify.** Print each CA's fingerprint in a container from the new image and on the proxy's machine, then compare:

```bash
openssl x509 -noout -fingerprint -sha256 -in serving-ca-new.crt
```

For a terminator's CA, the expected value comes from whoever owns that CA.

**Roll out.** Replace the running runners after the CAs change.